The deployments list in the Claude Managed Agents Console, which also includes a cron builder, has this address in the launch-your-agent skill's CMA API reference, where it is marked as documented:

```
https://platform.claude.com/workspaces/<workspace>/deployments
```

A deployment that has been created follows the same pattern with its id appended:

```
…/deployments/<DEPLOYMENT_ID>
```

The reference attaches a caution to that second form: confirm it on first click. A scheduled deployment is what runs an agent on a cron schedule.